**Letting a second review point back at the first**

A follow-up review must say which review came before it, which findings that review reported, and which of them have stopped applying. In the Claude Cookbook scheduled repository reviewer, built on the Python Claude Agent SDK, those answers live in `previous_review_id`, `previous_finding_ids` and `resolved`. The shared fields stay defined in one place, because the new schema is produced by merging the first-review schema rather than copying it, which prevents drift. The merged required list is:

```python
['review_id', 'verdict', 'findings', 'previous_review_id', 'previous_finding_ids', 'resolved']
```

The resulting schema is named `FOLLOW_UP_REVIEW_SCHEMA`.